A retry loop for Claude refusals should look for a credit token after every attempt, since a refused retry on the fallback model may hand back a fresh one under the fallback credit beta. If the attempts are streamed, the loop has to read each stream to its end. Both `fallback_has_prefill_claim` and `fallback_credit_token` arrive within `stop_details` in the final `message_delta` event.